How much of a departed member's content stays shared in a Claude organization can be measured two ways: by distinct resources, or by shares, where every audience of a resource counts once. A project shared with two audiences is one resource and two shares. The Compliance API reports the first figure as `resource_count` and the second as `share_count`. Counting stops at one fixed limit for both, so a `truncated` value of true means the real totals may be higher. These fields belong to the `org_user_shares_retained` activity from GET `/v1/compliance/activities`.